**process-optimization**

`process-optimization` analyzes and improves business processes as part of the Operations plugin for Claude. The plugin's marketplace page gives it a set of trigger phrases, which are things a user might say that call for the skill. Among them are "this process is slow", "how can we improve", "streamline this workflow", "too many steps", and "bottleneck".